Midway through a demo, a presenter has to restart the Minecraft server that the Agent Battle bot is playing on. He has a room waiting and needs to know whether he must also stop and relaunch the bot by hand.

He does not. The mineflayer bot in the Agent Battle bot server, from the anthropics/cwc-workshops repository, reconnects automatically if the Minecraft server restarts. It uses a 3-second backoff, meaning it waits that long before trying to connect again. He can leave `bot.js` running, bring the server back with `server.sh`, and then check the `connected` field in the bot's state snapshot:

```bash
./server.sh &
curl -s localhost:8088/state | jq .
```

The snapshot from `GET /state` lists `connected` as a top-level field, with the value `true` for a connected bot.